**Q: I've seen both `renderVideo()` and `attachVideo()` in Zoom Video SDK web code. Which one should I use to show a participant, and what do I do with the result?**

Use `attachVideo()`. The `video-sdk/web` skill in the Zoom plugin for Claude says to display video with `attachVideo()` rather than `renderVideo()`, which it describes as deprecated. The method is called on the media stream with a user ID and a quality setting, and it returns a video element. You then append that element to a container in the DOM yourself:

```javascript
import { VideoQuality } from '@zoom/videosdk';

const videoElement = await stream.attachVideo(userId, VideoQuality.Video_360P);
document.getElementById('video-container').appendChild(videoElement);
```

Here `stream` is the object that `client.getMediaStream()` returns after the join completes.